A business developer has a LinkedIn link that she wants to turn into a group of prospects. She also wants to check who is in her existing groups and what has happened with particular people.

In La Growth Machine (LGM), a multichannel sales outreach platform, she works with audiences and leads. The La Growth Machine extension for Claude includes five tools for them:

```
get_audience
get_audience_leads
create_audience_from_linkedin_url
get_lead_logs
get_lead_conversations
```

Going by the names, `create_audience_from_linkedin_url` fits her LinkedIn link, while `get_audience` and `get_audience_leads` cover an audience and the leads in it. For individual people there are `get_lead_logs` and `get_lead_conversations`. According to the marketplace listing, she needs no code: she installs the extension, enters her LGM API key and asks Claude.